A community health outreach group expects to add volunteer roles over the next few years. Its founder is torn between documenting every future position now and budgeting for a consultant at each stage of growth.

Claude Academy advises a third path for a volunteer management system built with Claude: begin with the core infrastructure for the roles and volunteer numbers that exist today. As the program expands, short requests extend it. For a new position, the founder asks Claude to "add materials for [new role]". For a new measurement, the request is to "expand the tracking system to include [new metric]". The bracketed words are replaced with the actual role or metric. Building incrementally in this way, with Claude maintaining consistency across the materials, is faster than creating everything at once or hiring consultants for each expansion phase.